**Q: Can't half-finished work and to-do items share one list in a conversation summary? They seem like the same thing to me.**

The Claude Cookbook recipe "Session memory compaction" keeps them apart. Its session memory prompt, which has Claude condense a long conversation into a structured summary, uses two headings.

Active Work covers what was in progress when the session ended: the specific task being performed, direct quotes showing exactly where work left off, and any partial results or intermediate state.

Pending Tasks covers remaining items that haven't been started. Within that list, the prompt asks Claude to distinguish between "explicitly requested" and "implied/assumed" items.

A chapter draft that stopped midway belongs under Active Work, while a chapter the author asked for but nobody has begun belongs under Pending Tasks.